**Collecting runs from a series made of SubSeries**

Some GEO entries bundle several SubSeries under one ID and are called SuperSeries. Gathering the sequencing runs for such an entry goes through its linked BioProject: once the entry is recognized as a SuperSeries, the BioProject accession is looked up and every SRA run belonging to it is retrieved. In the bio-research plugin from anthropics/knowledge-work-plugins, this process is automatic and is carried out by the nextflow-development skill's `sra_geo_fetch.py` script.